"Why was I logged out of my personal Claude plan too?" a freelance consultant asks the administrator of a client company. He belongs to that company's organization, to a second client's organization, and he also has an individual plan. The administrator had only meant to reset his work login.

This is how the Claude API's Sign Out User endpoint (`POST /v1/organizations/users/{user_id}/sign_out`) behaves. It ends the member's sign-in sessions and removes their trusted devices wherever they use Claude, including other organizations and individual plans, not only in the organization that made the call. An administrator should expect that reach before sending the request and can warn the member first. The consultant remains a member and can sign in again right away. The endpoint is in beta for Claude Enterprise organizations and requires the header `anthropic-beta: admin-user-sign-out-2026-10-08`.